**Q: How did people get a physical seat at Code with Claude? Could anyone just sign up?**

Signing up was not enough, because in-person seats at Code with Claude went through an application process. Anthropic said space was limited at these developer events, which it scheduled for San Francisco (May 6), London (May 19) and Tokyo (June 10). After in-person applications closed, Anthropic said that applicants would be notified of their status in early April, and that accepted attendees would hear by email. Anthropic also announced a livestream of the three events, with registration required for access.